`claude_code_review_repository_added` (schema object `ClaudeCodeReviewRepositoryAdded`) is an activity in the Claude Compliance API feed, listed by `GET /v1/compliance/activities`. It records that a repository was added to the organization-level Claude Code Review configuration. Its required string fields include `config_id` for the repository configuration, `repo_name`, `repo_owner` for the GitHub organization or user, and `trigger_mode` for when code review is triggered.